Before recommending a describe-it-and-build-it tool to the small businesses he advises, Kwame wants to know whether many people use it and whether the apps they make get any visitors.

Anthropic's case study on Lovable, a product that turns plain-language descriptions into software, reported numbers on both questions. On building, it said that more than 50 million projects had been created on the platform since the November 2024 launch, at a rate of over 200,000 per day. On traffic, it said that the apps people built on Lovable drew more than 600 million visits a month.

The first two figures count projects made, while the third counts visits to the resulting apps. Kwame can cite all three as what the case study reported when it was written.